Some requests about QuickBooks Online or Xero books cannot be answered, either because of the company's ledger or because of its subscription tier. In those cases, one Claude marketplace listing says, Claude states the limit plainly to the user and does not guess. That claim, made without reference to a specific Claude model version, comes from the listing for the accounting plugin NumbersGame MCP.